A person unsure about a first draft may want to compare a few layouts, learn why Claude arranged things as it did, hear ideas for making the design better, or have it checked for accessibility. Each of these is a request that Claude takes in conversation, including a request for 2–3 alternative layouts of a page. The place to make them is the chat beside the canvas in Claude Design.